An e-commerce team holds 900 test cases for a product-tagging feature built on the Claude API. One engineer tried to read them all and gave up partway through.

Reading everything suits only part of an eval, the scored test suite. The harness that runs cases and the grader that scores them are code and can be read end to end. A case set with hundreds of items cannot, so it is audited in three tiers. Tier 1 is a script of programmatic checks over the full set. Tier 2 is a close read of a stratified sample of twenty to fifty cases. Tier 3, meant for sets beyond a few hundred items, is a per-case LLM auditor that makes one isolated model call per case. At 900 cases, all three tiers apply.